Woodworkers keep project plans as PDFs in a folder on their laptops, and a desktop helper written in Python should answer questions with page references. The files have no web address, and each gets asked about once.

The Claude API's citations feature accepts a PDF inline as base64-encoded data. The script reads the bytes, encodes them, and decodes the result to a string for the `data` field:

```python
import base64
import pathlib
import anthropic

client = anthropic.Anthropic()
pdf_base64 = base64.standard_b64encode(
    pathlib.Path("/path/to/document.pdf").read_bytes()
).decode()

response = client.messages.create(
    model="claude-opus-5-6",
    max_tokens=1024,
    messages=[{"role": "user", "content": [
        {
            "type": "document",
            "source": {
                "type": "base64",
                "media_type": "application/pdf",
                "data": pdf_base64,
            },
            "citations": {"enabled": True},
        },
        {"type": "text", "text": "How long are the table legs?"},
    ]}],
)
```

Citations give page numbers starting at 1. A plan that is a scan with no extractable text can't be cited, because Claude can't cite images.